**Q: After attaching a memory store to a Claude Managed Agents session, do I have to put its location in my system prompt so the agent can find it?**

You don't need to write that yourself. A memory store, the beta feature that gives agents text documents persisting across sessions, is mounted as a directory in the session's sandbox when you attach it. For each mount, Managed Agents automatically inserts a note into the system prompt that describes it and points the agent to the right place. If a session has several stores attached, every mount is described this way. Amazon Bedrock is the exception to the directory model: there, stores are reached through service-run memory tools.